A progress update, the short note that Claude writes between tool calls on supported models such as Claude Opus 5.5, arrives in a Messages API response as a thinking block of its own. Its position is fixed relative to the tool call: it sits immediately before the call that it introduces. For instance, a note saying that Claude is checking session.py comes just ahead of the `read_file` call on that file. Seeing the block's text requires the beta display setting, `thinking.display` set to `"updates"`.